**Only my advisor's model was retired. Is the agent still usable?**

*The main model on my Claude Managed Agents agent is current. The advisor runs an older model that just reached retirement. Will sessions simply start without advice?*

No. Once a model is retired, creating a session with an agent version that uses it returns a 400 error, whether it serves as the agent's model or as its advisor model (the second model that the agent consults).

The fix in Claude Managed Agents (beta) is to update the agent so that it no longer uses the retired model, and to resend the model settings you want to keep, such as `effort`, `speed` and `inference_geo`. If your code pins an agent version when it creates sessions, pin the new version, because the old one still names the retired model.